**Does the clinical-trial-protocol skill tell me anything before it kicks off the sample size script?**

It does. The clinical-trial-protocol skill, part of Anthropic's anthropics/healthcare repository, instructs Claude to show a message before running `scripts/sample_size_calculator.py`. The message is headed "Calculating Sample Size", says that a statistical power calculation is running with your parameters, and lists four things that will happen:

```
This will:
• Calculate the required sample size per arm
• Adjust for expected dropout rate
• Generate detailed assumptions for the statistical section
• Save results to waypoints/02_sample_size_calculation.json
```

An arm is one group in the trial, such as treatment or control. The message ends by asking you to wait while the calculation completes.